**Q: I'm new to tool use with the Claude API. Claude can now ask for any of several tools, so how does my Python code run the right function?**

Write a tool router: a function that checks the tool name, calls the matching function with the provided input, and returns the result. The Claude Academy course "Building with the Claude API" names it `run_tool` and gives each tool one `if` or `elif` case:

```python
def run_tool(tool_name, tool_input):
    if tool_name == "get_current_datetime":
        return get_current_datetime(**tool_input)
    elif tool_name == "add_duration_to_datetime":
        return add_duration_to_datetime(**tool_input)
    elif tool_name == "set_reminder":
        return set_reminder(**tool_input)
```

The `**tool_input` syntax unpacks the input into keyword arguments for the function being called. To support another tool, add one more `elif` case that follows the same shape.